**The Code endpoints of Anthropic's Compliance API**

Anthropic's Compliance API groups its operations on Code Artifacts under one path, `/v1/compliance/apps/code/artifacts`. Four endpoints live there: List Code Artifacts, Download Code Artifact Version Content, Download Code Artifact Content, and Delete Code Artifact. Three of them use the GET method, and one uses DELETE.

```
GET    /v1/compliance/apps/code/artifacts
GET    /v1/compliance/apps/code/artifacts/{artifact_id}/versions/{version_id}
GET    /v1/compliance/apps/code/artifacts/{artifact_id}/content
DELETE /v1/compliance/apps/code/artifacts/{artifact_id}
```

The shortest path belongs to List Code Artifacts. Its scope is set by the organization hierarchy: it lists the Artifacts that are owned by organizations under the parent organization. It is the only one of the four whose path carries no `{artifact_id}`, the placeholder that names a single Artifact.

Adding an Artifact's identifier and the segment `/content` gives Download Code Artifact Content. This endpoint returns what the Artifact currently holds. The content is streamed as the body of the response and arrives in chunks, and the response has no `Content-Length`, the HTTP header that would otherwise announce the size of the body. The sibling download endpoint takes a `{version_id}` in its path as well and addresses one version.

Delete Code Artifact uses the Artifact's path with nothing after the identifier. It acts on the whole Artifact: the Code Artifact and all of its versions are permanently deleted. Anthropic describes it as "a destructive operation that cannot be undone."